**CAPTCHAs and Anthropic's bots**

CAPTCHAs, the challenges that websites use to screen out automated visitors, are one example of anti-circumvention technology. Anthropic will not attempt to bypass CAPTCHAs for the sites it crawls. The commitment is broader than that one example: Anthropic's three web robots, ClaudeBot, Claude-User and Claude-SearchBot, respect anti-circumvention technologies, which Anthropic lists among its principles for collecting data from the web.